A garden-center chain has a house checklist for locking down containers, and its developer wants to see how much is already covered before connecting the plant-stock server to claude.ai. The reference Compose file for a Claude Enterprise MCP tunnel defines one shared block:

```yaml
x-hardening: &hardening
  user: "65532:65532"
  read_only: true
  security_opt:
    - no-new-privileges:true
  cap_drop:
    - ALL
  logging:
    options:
      max-size: "10m"
      max-file: "3"
```

All three services, `setup`, `mcp-proxy` and `tunnel-client`, include it with `<<: *hardening`. They share the same user, the read-only setting, the dropped capabilities, `no-new-privileges:true` and the log limits.

The block doesn't settle her checklist. The Docker Compose files are a reference deployment, and the engineer deploying them is responsible for adapting them to the organization's security requirements.